**Is there an official list of tool names for validating user input?**

*My app lets people type tool names into a settings form, and I pass them to the TypeScript Agent SDK. I've been hardcoding a list.*

The SDK exports two constants for checking tool names that your users enter: `BUILTIN_TOOL_NAMES` and `LEGACY_TOOL_NAME_ALIASES`. Both use the spelling you would write in permission rules, hook matchers, and the `tools` and `disallowedTools` options. They are alpha and require Agent SDK v0.3.301 or later. You can import them from `@anthropic-ai/claude-agent-sdk` or from `@anthropic-ai/claude-agent-sdk/core`.

```typescript
import {
  BUILTIN_TOOL_NAMES,
  LEGACY_TOOL_NAME_ALIASES,
} from "@anthropic-ai/claude-agent-sdk";
```

A name found in neither constant can still be valid, since `BUILTIN_TOOL_NAMES` omits MCP tools and some built-in tools.